# Plan review: an IT team's draft for the Claude Enterprise seat migration

An IT team drafted four tasks for the conversion of its Standard and Premium seats to Claude Enterprise seats. The team provisions users from its identity provider through SCIM, with group mappings enabled. Reviewer comments follow each task.

**Draft task 1: "Record the new organization UUID and set up SSO again."**
Remove this. The migration creates no new org, so the organization ID and UUID are unchanged. SSO and domain verification stay in place, as do Compliance API access and keys, admin roles and permissions, and feature or capability toggles.

**Draft task 2: "Warn staff that conversations and projects will be lost."**
The warning is wrong. Conversations, projects and memories remain, along with all user accounts and sessions.

**Draft task 3: "Remove each seat, add it back and send fresh invites."**
None of this is needed, because seats convert in place without being reissued. Replace the task with verification after the conversion. Confirm the Claude Enterprise seat count in Organization settings → Billing. Spot-check seat assignments in Organization settings → Members. Verify the org-level and individual spend caps in Organization settings → Usage.

**Draft task 4: "Leave SCIM alone."**
Two checks are missing. First, every group that needs seats under the new consumption model should be listed in the Enable group mapping table. That table is at Organization settings → Organization and access → User provisioning → SCIM directory sync. Second, once the seats have converted, confirm that group assignments reference the new seat type.